**Labeling a dashboard column fed by `chats_count`**

*Quick one. Our internal dashboard shows `chats_count` for each Claude Enterprise project under the heading "Chats". Is that heading right for every row?*

It is wrong for rows where `is_coordinated` is `true`. Those are projects in the new projects experience, and such a project holds remote sessions, where Claude runs the work, in place of chats. For them the Compliance API fills `chats_count` with the number of those sessions, despite the field's name. The count also stops at 5,000, so a cell showing that value is at the ceiling and should not be presented as an exact total. Label those rows "Sessions", and keep "Chats" for classic projects, where `is_coordinated` is `false`.